A failed cash read from the accounting ledger does not stop a business pulse report, and it is not attempted a second time. In Anthropic's Small Business plugin, the business-pulse skill instructs Claude to move on without retrying whenever that read comes back as an error, empty, or "not connected". The whole Cash section is then marked, with the affected ledger identified by name, using the wording "n/a — ledger unavailable".